Choosing where to host a sawmill's cut-planning bot, a developer narrows the options to two: build it on Claude Managed Agents, or call Claude through the company's existing Amazon account. The bot must look at a desktop planning program and operate it with mouse and keyboard.

That requirement points to the computer use tool (`computer_toolset_20260801`), and it settles the first option: the tool isn't currently available in Claude Managed Agents.

The Amazon route is open. The computer use tool is listed as stable on these platforms:

- Claude API
- Claude Platform on AWS
- Amazon Bedrock
- Amazon Bedrock (bedrock-runtime)
- Microsoft Foundry
- Claude Models on Google Cloud (Anthropic managed)
- Claude Models on Google Cloud (Google managed)

The tool is a client toolset, which means the sawmill's application runs every call in an environment that the developer controls. The developer should also check which tool version the chosen model accepts, because this varies by model.